**A transcript whose beginning has expired**

Retention can remove the start of a local session (a Claude Enterprise session on a user's machine) while later calls survive. The Compliance API returns the surviving messages behind a single placeholder for the expired portion. Once no call is left, the messages endpoint answers 404 Not Found, the status it also uses for nonexistent sessions, sessions under zero data retention and organizations the key cannot read. Malformed session IDs produce 400 Bad Request. The leading placeholder has provenance type `content_unavailable` and the reason `retention_elapsed`.